A schema that worked with Claude Sonnet 5.5 can draw a 400 error from the Claude API after a move to Claude Sonnet 5.6. With structured outputs or strict tool use, a likely cause is a keyword from outside the JSON Schema standard, since the newer model rejects most of them. The remedy is to find each nonstandard keyword and either delete it or swap it for something else. One keyword to search for is `nullable`.